`target_type` is an optional query parameter of List Plugin Installation Settings, the Plugins API endpoint `GET /v1/organizations/plugins/{plugin_id}/installation_settings` for Claude Enterprise organizations. It limits the results to settings for one kind of target. The value `organization` returns only the Plugin's organization-wide setting, and `rbac_group` returns only settings held by RBAC Groups.

```bash
curl "https://api.anthropic.com/v1/organizations/plugins/$PLUGIN_ID/installation_settings?target_type=rbac_group" \
    -H 'anthropic-version: 2026-10-21' \
    -H "Authorization: Bearer $ANTHROPIC_API_KEY"
```